The ID `claude-mythos-5-2` replaces `claude-mythos-5` when upgrading from Claude Mythos 5 to Claude Mythos 5.2, a model available only to organizations verified through Anthropic's verification programs. In Python:

```python
model = "claude-mythos-5"  # Before
model = "claude-mythos-5-2"  # After
```

If Claude Mythos 5.2 acts as the executor with the advisor tool (beta), the advisor has its own `model` value to update. It must be `claude-mythos-5-2` or `claude-fable-5-2`.